# Questions and Answers on the Unit-Economics Skill

**What is it, and when does it activate?**
It is a skill in the private-equity vertical plugin of Anthropic's GitHub repository anthropics/financial-services, and it analyzes private equity targets. Its scope is annual recurring revenue (ARR) cohorts, LTV/CAC, net retention, payback periods, revenue quality and the margin waterfall, and it describes itself as essential for software/SaaS, recurring revenue and subscription businesses. The trigger phrases are "unit economics", "cohort analysis", "ARR analysis", "LTV CAC", "net retention", "revenue quality" and "customer economics".

**How are LTV and CAC calculated?**
CAC, or Customer Acquisition Cost, equals total sales and marketing spend divided by new customers acquired. LTV, or Lifetime Value, equals (ARPU × Gross Margin) / Churn Rate, ARPU being average revenue per user. Healthy businesses should show an LTV:CAC ratio above 3x. CAC payback counts the months to recover acquisition cost, and blended results are also split into enterprise, SMB and mid-market segments.

**Is net retention above 100% enough?**
Not alone. Net retention (NDR) is the percentage of beginning ARR retained with expansion included, while gross retention leaves expansion out. Strong expansion can lift NDR past 100% and conceal high gross churn, so the skill requires both numbers.

**Which data matters most?**
Cohort data, because the skill ranks cohort analysis as the single most important view for revenue quality and tells Claude to push for it. The matrix lists annual cohorts by year, in absolute dollars and indexed to Year 0 = 100%. Raw customer-level data should always be requested if available, as aggregates can hide problems.

**What does the analysis deliver?**
It yields an Excel workbook (ARR bridge, cohort matrix, unit economics dashboard), a summary slide of key metrics and benchmarks, and red flags with areas for further diligence.